**What do I lose in a Claude Desktop SSH remote session if the host has no SFTP?**

On a Linux or macOS host without working SFTP, a Claude Desktop SSH remote session can still run, but five things are switched off:

* Image and document previews
* File attachments
* The Changes pane
* Plugins that Claude Desktop copies over from your device
* File downloads, apart from text files of up to 1 MiB

For a file you can't fetch, the download option either doesn't appear or fails with `Couldn't download <name>`. One exception applies with Claude Desktop 4.23118.0 or later: some connections from Windows devices bypass the host's SFTP service for these features, so they can keep working for a while after SFTP goes away.